**How to Add Standalone Claude Science App Work to Claude**

Use these steps to copy projects from the closed Claude Science desktop app into your Claude account.

1. Go to the computer where you used the app. A phone won't work, because app work can't be added from one.
2. Quit the app if it's open. Closing its window isn't enough.
3. Open claude.ai/move-claude-science.
4. Check that you're signed in to the Claude account and organization that should receive the work.
5. Follow the steps to choose the **orgs** folder inside your Claude Science folder.
6. Select the projects to add, and review what comes with them.

The process uploads a copy to your Claude account, and the originals stay where they are. How long it takes depends on how much you add.

**If you used several computers.** Each machine holds its own app work, so run through the steps once on every computer where you used the app.

**When you can do this.** You can add work at any time and come back to add more, even after your app access has ended. Organizations with HIPAA compliance enabled are the exception: they can't add work after March 31, 2027. On Team and Enterprise, your admin may need to allow adding app work first, or adding may not be available for your organization yet.

**If you kept working in the app afterward.** Anything you did in the standalone app after adding a project doesn't reach Claude automatically. Add your work again to bring it over. That option is gone for a project you have since shared, upgraded, or archived in Claude.